**Picture first, instruction second**

Both Python examples in the Claude Cookbook tutorial on passing images to the Claude API (March 3, 2024) arrange the user message the same way: the picture leads and the written request comes after it. In terms of the `content` list, the first element is the `"type": "image"` block and the second is the `"type": "text"` block. The sonnet example, with `base64_string` holding the encoded JPEG, looks like this:

```python
{
    "role": "user",
    "content": [
        {
            "type": "image",
            "source": {"type": "base64", "media_type": "image/jpeg", "data": base64_string},
        },
        {"type": "text", "text": "Write a sonnet based on this image."},
    ],
}
```